For a command-line calculator assistant in Java, a developer wants to print Claude's reasoning with a label and the answer without one. His first attempt grabbed only the first item of the response and treated it as the answer.

A Claude API response holds a sequence of content blocks, and thinking and text arrive as different kinds of block. In the Claude Java SDK, the approach is to loop over `.content()` and ask each `ContentBlock` for both kinds, acting on whichever is present. The request below also opts in to summarized thinking, because Claude Opus 5.6 returns empty thinking text by default. Here `client` is an `AnthropicClient`.

```java
MessageCreateParams params = MessageCreateParams.builder()
    .model("claude-opus-5-6")
    .maxTokens(16000L)
    .thinking(ThinkingConfigAdaptive.builder()
        .display(ThinkingConfigAdaptive.Display.SUMMARIZED).build())
    .addUserMessage("What is 27 * 453?")
    .build();

for (ContentBlock block : client.messages().create(params).content()) {
    block.thinking().ifPresent(t -> System.out.println("[thinking] " + t.thinking()));
    block.text().ifPresent(t -> System.out.println(t.text()));
}
```